**What kind of work is eating our Claude Tag budget?**

*I can see which channels cost the most, but I can't tell if it's people asking for things or Claude doing stuff by itself.*

The Claude Tag analytics page at `claude.ai/analytics/claude-tag` answers that. It divides channel spend into four categories so you can see which kind of work drives it:

* **Engaged**: threads where someone @-mentioned Claude, replied to it, or asked it for a reminder
* **Proactive**: work Claude picked up or began by itself before anyone addressed it
* **Scheduled**: recurring scheduled work
* **Monitoring**: Claude reading the channels it belongs to, which isn't billed

For your question, compare Engaged with Proactive. The shares are approximate, and the page updates once a day.